**When a draft says to check with the professor**

A clinic student may see `CHECK WITH [PROFESSOR] BEFORE SENDING`, or the `BEFORE FILING` variant, on an output from Claude for Law School Clinics. The label means that the output concerns a flagged topic and that the professor should be consulted first. No review queue comes with it, because the skill named supervisor-review-queue operates only when the professor selected formal review. These labels belong to the supervision mode called "configurable flags."